`unrestricted` networking in a Claude Managed Agents environment places no limit on the `web_search` and `web_fetch` tools. The same is true of self-hosted environments, where tool execution such as `bash` runs in a container in the developer's own infrastructure. The contrast is with `limited` networking, under which the environment's `allowed_hosts` list determines which hosts the two web tools can return content from.